**I heard the Claude Code engineer who had Claude lay out all the design decisions on one page got nothing lasting out of it once the build started. Is that right?**

No. According to Kevin Martin's December 16, 2026 article "How the Claude Code team uses Artifacts," that engineer kept the format as a skill they can rerun. The artifact, a page Claude built ahead of work that had many open design choices, gave each decision a description, a diagram, an example, and Claude's recommendation with supporting evidence. It was ephemeral, meaning useful only for a short time, and its job ended when the engineer submitted their picks and Claude began building in the repo. Martin cites the saved skill as a case of keeping part of an ephemeral artifact before discarding it.